**How can a model be "better at finding bugs" and still score lower recall on my benchmark? That sounds contradictory for Claude Opus 4.8.**

Finding a bug and reporting it are separate acts, and your benchmark sees only the reports. In Anthropic's internal evals, Claude Opus 4.8 has both higher recall (the share of real bugs reported) and higher precision (the share of reports that are real bugs) than prior models. Under a conservative review prompt, though, Claude Opus 4.8 can investigate the code to the same depth while converting fewer of those investigations into reported findings, especially for lower-severity bugs. Precision typically rises in that setup, and measured recall can fall even though the underlying bug-finding ability has improved.